**Runbook: clearing the queue of requests for higher spend limits**

This runbook is for Claude Enterprise admins who handle spend limit increase requests, which are members' requests for a higher limit, through the Spend Limits API.

**Access.** Use an Enterprise Admin API key created in claude.ai by the primary owner, who also picks its scopes. Steps 1 to 3 use `GET` and need `read:spend_limits`. Step 4 uses `POST` and step 5 uses `POST` and `DELETE`, so both need `write:spend_limits`.

1. **List the requests.** Call `GET /v1/organizations/spend_limit_increase_requests`. The listing comes with the context needed to decide.
2. **Open one request.** Call `GET /v1/organizations/spend_limit_increase_requests/{id}`.
3. **Compare with the rest of the organization, if useful.** `GET /v1/organizations/spend_limits/effective` returns all current members, each with the limit that applies to them, the level it was resolved from (`source`) and their spend so far in the period.
4. **Decide.** Send `POST /v1/organizations/spend_limit_increase_requests/{id}/approve` or `POST /v1/organizations/spend_limit_increase_requests/{id}/deny`.
5. **Manage overrides directly when needed.** `POST /v1/organizations/spend_limits` fixes a member at a chosen limit that takes precedence over anything inherited. `DELETE /v1/organizations/spend_limits/{spend_limit_id}` removes that override.

**Caution on deletion.** Removing an override sends the member back to the inherited limit, but a member with nothing to inherit becomes unlimited. Check that an inherited limit exists before deleting an override if the member should remain capped.

**Out of scope.** A manager may ask how a requester's cost changed over time before agreeing to an increase. Per-user and time-bucketed usage and cost reporting comes from the Analytics APIs or the Usage and Cost Analytics API, not from the Spend Limits API.